**How an MCP client asks for progress updates**

To receive updates on a long-running request, a client using the Model Context Protocol (MCP, version 2026-07-28) signals its interest in the request itself. The signal is placed in `params._meta`, the request's metadata, alongside the `_meta` fields that every request MUST include. Its name is `progressToken`. The snippet below leaves out the other metadata for brevity:

```json
"_meta": {
  "progressToken": "abc123"
}
```